An analytics firm's GitHub-synced Claude marketplace references two plugins from elsewhere: one in a partner's private github.com repository under a different owner, and one on an unrelated Git server. Neither will sync. In a synced organization marketplace on Claude Team or Enterprise plans, a source can be private only in specific cases, such as a github.com source sharing the marketplace repository's owner (subject to conditions). Every other source is fetched without credentials, so it must be a public repository on github.com, gitlab.com, or bitbucket.org, and sources on any other host are rejected. For code in a private repository that doesn't qualify, copy the plugin folders into the marketplace repository, using a git subtree or a CI step that vendors the files, and change each source to a relative path:

```json
"source": "./plugins/my-plugin"
```